**A cleanup script that fails on its second run**

Dmitri wrote an offboarding script for a consulting agency. When a client engagement ends, it takes the client's workspace off the list kept by a telemetry destination, where spans are sent. The first run succeeded. A colleague reran it the next day with the same IDs, and the script crashed with a 404.

The script calls the Claude API's Remove a Telemetry Destination Workspace endpoint, `DELETE /v1/organizations/telemetry_destinations/{destination_id}/workspaces/{workspace_id}`. That endpoint returns 404 when the workspace is not on the destination's workspace list. After the first run removed the entry, there was nothing left to remove.

Dmitri changes the script to catch the 404 and log it for review instead of aborting. He keeps separate handling for 400, which the endpoint returns when the destination's `workspaces.type` is `all`.